# Billing accounts and credit in Claude for Government

Claude for Government holds a tenant's credit in **billing accounts**. A billing account is a funding pool that Anthropic sets up for the tenant. It carries a dollar balance of credit, and Anthropic adds credit to it as part of the agency's procurement.

Organizations attach to these pools by a simple rule: every organization is linked to exactly one billing account, while a single account may serve several organizations. An organization therefore never draws from two accounts, but it may share its balance with others.

Whether usage reduces the balance depends on the seat tier:

- Usage on **self-managed seat tiers** draws directly from the billing account's balance.
- Usage on **Anthropic-managed seat tiers** is covered by the seat price and is not taken from the balance.

A **spend cap** bounds one organization's draw on its account. It limits how much that organization can spend from its billing account in a 5-hour or a 7-day window. The balance belongs to the account, whereas the cap belongs to a single organization.

Tenant administrators work with both on the **Billing** page of the tenant admin area. For each billing account, the page reports the **available balance** along with any credit that expired unspent since credit was last added. The same page is where the per-organization spend caps are set.